Demonstrating compliance, investigating incidents, and keeping customer trust are all enabled by being able to link an AI agent's action to its triggering input and say why the agent responded as it did. Regulated industries dealing in financial, health, or personal data cannot treat this capability as optional, according to Anthropic. Its guide "Zero Trust for AI Agents" calls the capability decision explainability and covers it in the phase on measurement.